A CTO is asked by her board whether the team ships faster since adopting an AI coding assistant. She needs a short list of measures to compare across the two periods.

The sample Claude Code Productivity Report in Anthropic's `claude-code-monitoring-guide` repository sets "Before Claude" against "After Claude" on five measures. Average feature implementation time goes from 4.2 to 3.1 days, shown without a percentage. The other four each carry a percentage change: commits per week from 8.2 to 9.6 (+17.1%), review cycles from 2.4 to 2.1 (-12.5%), merge time from 7.5 to 6.3 hours (-16.0%), and pull request (PR) size from 165 to 145 lines of code (-12.1%). These values are sample data, not measured results. The CTO can adopt the five measures and fill them in with her own team's figures.